**When Claude reaches a bad conclusion, my habit is to rewrite the prompt blind and retry. Is there a less random way to debug?**

Look at the reasoning before you change anything. Send the request with thinking, Claude's feature for reasoning before it answers, and set the display option like this:

```text
display: "summarized"
```

The response then carries summarized reasoning in its `thinking` blocks. Read those blocks whenever an answer looks wrong. They can reveal faulty logic or a mistaken assumption behind the result. Anthropic calls this chain-of-thought verification and lists it among the advanced techniques for reducing hallucinations, which are outputs that are factually wrong or inconsistent with the given context. What you read is a summary of the reasoning. Like the other techniques, this one doesn't eliminate errors, so validate critical information separately.